**I assumed only an admin credential could run the check for which customers get zero data retention. Do I have to borrow one?**

No. The credential for the end-customer zero data retention (ZDR) eligibility check on Claude Platform needs the developer role or higher, so the developer role is enough. ("End customers" are the customers your platform serves.)

The kind of credential depends on where the code runs:

- **Your own machine:** CLI sign-in.
- **A workload:** a Workload Identity Federation token with the `workspace:developer` scope.

The admin requirement you may be thinking of concerns a different step. Accepting the Platform Zero Data Retention terms, which must happen before your company gets Anthropic's eligibility list, is done by an admin of the organization that creates your user profiles.